**Runbook: refusals in a service that uses two APIs on Claude Platform on AWS**

This runbook is for on-call engineers whose service calls both the Messages API and Managed Agents. A classifier refusal occurs when a safety classifier, a check on requests and responses, declines a request and the response contains no answer or only part of one.

1. **Identify the API.** Classifier refusals are always on in both. On Claude Platform on AWS, their status is Available for the Messages API and Beta for Managed Agents.

2. **Identify the model.** For Managed Agents, nine are covered: Claude Fable 5.2, 5.1 and 5, Claude Opus 5.6, 5.5 and 5, Claude Sonnet 5.6 and 5.5, and Claude Haiku 5.5. Managed Agents on the Claude API covers the same nine, and neither platform names a Claude Mythos model for it. The Messages API list on Claude Platform on AWS holds these nine too, which is the Amazon Bedrock (bedrock-runtime) list less Claude Mythos 5.2 and Claude Mythos 5.1.

3. **Confirm a Messages API refusal.** The HTTP status is 200, so look for `stop_reason` equal to `refusal` before reading the content. The check is needed for any listed model on Amazon Bedrock, Amazon Bedrock (bedrock-runtime), Claude Platform on AWS, Claude Models on Google Cloud and Microsoft Foundry, where the Messages API status is Available.

4. **Verify the platform if the ticket mentions Managed Agents.** Just two platforms list classifier refusals for it, both in beta: the Claude API and Claude Platform on AWS. Both Amazon Bedrock platforms, both Google Cloud options (Anthropic managed and Google managed) and both Microsoft Foundry hostings (Anthropic and Azure) list the Messages API alone.